# Code review: Package Tracking Watcher

This review covers `agent/custom_scripts/listeners/package-tracking.ts`, an example TypeScript listener (an event-driven script) in the Claude Agent SDK email agent demo. It has `id: "package_tracking"`, fires on `event: "email_received"`, and makes no `context.callAgent` call to Claude. Everything rests on string and regex helpers.

```typescript
const trackingNumber = extractTrackingNumber(email.body);
const status = extractStatus(email.subject);
const carrier = extractCarrier(email.from);

const emoji = status === "delivered" ? "📦✅" : "📦";

await context.notify(
  `${emoji} Package ${status}${carrier ? ` via ${carrier}` : ""}: ${email.subject}`,
  {
    priority: status === "delivered" ? "high" : "normal"
  }
);
```

**Priority.** A delivered package gets `"high"` and every other status gets `"normal"`. The message carries the status, the carrier when one is known, and the subject.

**Unused value.** `trackingNumber` is computed but never placed in the notification. Add it to the template if users should see it.

**Pattern order.** `extractTrackingNumber(body)` returns the first match, or `null` when nothing matches:

```typescript
const patterns = [
  /\b[0-9]{10,}\b/,           // Generic long number
  /\b1Z[A-Z0-9]{16}\b/,       // UPS
  /\b[0-9]{12,22}\b/          // FedEx
];
```

Any number that fits the FedEx pattern already fits the generic one, which is tried first. An unrelated number of ten or more digits also wins over a UPS code.

**Status.** `extractStatus(subject)` lowercases its input, tests "delivered", "out for delivery", "shipped" and "label created" in that order, and otherwise returns "updated".

**Carrier.** `extractCarrier(from)` maps the sender domain to UPS, FedEx, USPS or Amazon, or returns `null`:

```typescript
if (from.includes("ups.com")) return "UPS";
if (from.includes("fedex.com")) return "FedEx";
if (from.includes("usps.com")) return "USPS";
if (from.includes("amazon.com")) return "Amazon";
return null;
```

It receives `email.from` without lowercasing, so a sender written as `UPS.com` yields no carrier.